Enterprise Frontier Safeguards, abbreviated EFS, is an Anthropic offering that approved companies can make available to their own customers as of December 17, 2026. Two conditions apply to this arrangement: the company doing the offering has to be approved, and the customer receiving EFS has to be eligible. The ability to offer EFS to customers is in beta.